Amara is extending Claude Code for her data team and wants her code to give a verdict on a tool call only once the team's existing pre-run checks in settings files have finished.

The `tool.check` event suits that timing. A mod registers handlers for Claude Code events with `on(eventName, handler)`, and `tool.check` fires after the `PreToolUse` hooks have run. A `tool.call` hook is entered earlier than most of them, because `PreToolUse` hooks outside managed settings run only after the last mod calls `next`.

To refuse at `tool.check`, Amara's hook returns `{ decision: 'deny', reason: 'the reason' }`. Approving has a limit: there are permission rules and `PreToolUse` hook decisions that a `tool.check` hook's `allow` can't replace. She shouldn't design her mod on the assumption that an `allow` overrides whatever was decided before it.